A developer building a support agent lets customers type in their own tool server details, which his app hands to the Agent SDK's `setMcpServers()` method. Some submissions come back with errors. The method validates each `McpServerConfig`, the type that describes an MCP server, and can report:

```
"command" must be a non-empty string
"args" must be an array of strings
A remote server needs a "url" string
A "url" needs "type": "http" or "sse"
Unsupported "type"
```

Each message points to a field. His form was sending `args` as one long string and leaving `type` off entries that had a `url`. He splits the arguments into an array of strings, sets `type` to `"http"` or `"sse"` whenever a `url` is present, and rejects an empty `command` before calling `setMcpServers()`.